The organization pin stops the Anthropic Terraform provider when its key belongs to a different organization than the one in `organization_id`. For Claude Tag, whose API is in beta for Claude Enterprise organizations only, the provider block takes your Claude Enterprise organization's ID, and the provider needs an Enterprise Admin API key for that same organization.

```hcl
organization_id = "<your Organization ID>"
```

To find the value, make that organization active in claude.ai and read **Organization ID** under **Settings > Account**.